After a package upgrade, a test in Kenji's C# project failed. It feeds badly encoded text into the code that turns Claude's JSON into a typed object, and the exception it expected never came.

The cause was version 13.19.0 of the Anthropic C# SDK (2026-12-09). To save memory, `StructuredOutput.Parse<T>(JsonElement)` and `StructuredOutputModel.FromJsonElement<T>`, two structured output helpers, stopped copying the element to a string. For an element with invalid UTF-8 they began throwing `JsonException` in place of `InvalidOperationException`, so Kenji's test and catch blocks should expect `JsonException`.

Two cases throw nothing at parse time: when `T` has no property for the invalid value, and when the property keeps it as raw JSON (`JsonElement`, `object` or extension data). Reading such a value as a string later throws `InvalidOperationException`, so code that reads those raw values may still need to handle it.